`host.id` is a resource attribute in Claude Code's OpenTelemetry data, added when `OTEL_RESOURCE_INCLUDE_HOST=1` is set on v2.1.326 or later. Its value is the operating system's machine ID, and it is not hashed. On Linux it is the contents of `/etc/machine-id`, on macOS `IOPlatformUUID`, and on Windows the `MachineGuid` registry value. Claude Code omits the attribute when it can't read an ID, for example in a container whose image has no machine ID.